**Decision guide: which dictation data handling applies to you?**

The Claude mobile apps offer dictation, in which spoken words are transcribed and the resulting text prompts Claude the way a typed message does. To work out how Anthropic handles the data from a dictated prompt, start with the product and then look at the type of data.

**First, identify the product.**

- On a consumer product such as Claude Free, Pro or Max, the handling described below applies. It also applies when an account from one of those plans uses Claude Code.
- On a commercial product such as Claude for Work or the Anthropic API, consult the separate documentation that Anthropic provides for commercial products. The handling below is stated for consumer products only.

**Second, for a consumer account, identify the data in question.**

| Data | What happens to it |
|---|---|
| Audio recording | Deleted once the speech has been converted to text |
| Text of the chat | Retained in accordance with Anthropic's retention periods |
| Your voice, as training material | Not used to train Anthropic's models |
| Transcribed text, as material for improving Claude | May be used according to your privacy settings, if you have allowed chats or coding sessions to be used for this |

**Third, match the concern to the row.** A Claude Free user asking whether a recording is kept is answered by the first row. A Pro user asking whether dictated words can be used to improve Claude needs the last row, and the answer depends on the permission that the user has given.